**Migration memo: client assumptions to revisit when a Managed Agents agent gains subagents**

*To the team adding a `multiagent` roster to our Claude Managed Agents (beta) agent.* The client still creates one session and reads one stream, but the session now holds a primary thread plus a thread per subagent. Three habits need review.

**Where we state what we want.** Our tools use the `auto` permission, under which the server decides on a call and asks the client when it reaches no determination. In a multiagent session the server takes our intent only from the primary thread: the text of `user.message` events and the description in a `user.define_outcome` event. Put the purpose and limits of the job there. Do not assume those two places are all the server looks at, because other session text can be read too and can tilt a decision, even toward allowing a call.

**How we log refused calls.** Subagent calls that pause for approval are cross-posted to the primary thread. Calls the server denies under `auto` are not. The denied call's event and its error tool result show up only on that subagent's thread stream, and the subagent carries on working. A denial log built from the primary stream will miss them.

**What our cancel call stops.** The existing Python code sends this:

```python
client.beta.sessions.events.send(session.id, events=[{"type": "user.interrupt"}])
```

With no `session_thread_id`, it now interrupts the primary and all other non-archived threads. That suits "cancel everything." For "stop this one subagent," add that thread's `session_thread_id`. On the `multiagent_20261001` type, `workflows` defaults to enabled, and open workflow runs and their threads have their own interrupt rules.